`MEETING_STATUS_INMEETING` is the status that a Zoom Windows Meeting SDK app reaches once it has joined a meeting successfully, and raw video capture cannot begin before that point. The Zoom plugin's raw video capture guide lists it as the last of three prerequisites: initialize the SDK, authenticate with a JWT token, and join the meeting. The guide points to its Authentication Pattern page for this setup.